**Is server-side OpenTelemetry tracing limited to certain Claude models or to the Messages API? We're on Claude Platform on AWS and also use Managed Agents.**

It covers your setup. API tracing, in which the Claude API emits a span for each model request and each tool use that it runs, is available on all models for both the Messages API and Managed Agents.

The feature is stable on three platforms: the Claude API, Claude Platform on AWS, and Claude Models on Google Cloud (Anthropic managed). To receive spans, add a destination, which gives the API your OTLP endpoint and credentials. On Claude Platform on AWS, you sign in to the Claude Console through the AWS Console.